Comparing an hour's busiest minute with the limit currently in force is possible for both directions of Claude API traffic, for a given rate limit such as a single model's. On the Claude Console Usage page, the hourly peak of output tokens per minute and the matching limit are drawn in **Rate Limit - Output Tokens**. The hourly peak of uncached input tokens per minute and its limit are drawn in **Rate Limit - Input Tokens**, which adds the cache rate: the share of input tokens that came from the cache.